**Q: New to this. Our team decides a lot of things in hallway chats, and the AI agent we work with never seems to know about them. What should we change?**

Write those decisions down where the agent can reach them. Claude Academy's course "Building Effective Human-Agent Teams" puts the rule plainly: for an agent, if something isn't written down and accessible, it doesn't exist. A decision made aloud in a hallway fails that test, and so does a note the agent has no access to.

The course's advice for a human-agent team, one made up of people and AI agents, is to work in public and give agents broad context. Both conditions count: the information has to be written, and the agent has to be able to get to it.